**Q: Before I put three hours into Claude Academy's course for scientists, what will I actually be able to do afterward that I can't do now?**

AI Fluency for Scientists (beta) on Claude Academy lists three abilities you should have by the end:

- Getting help with the analysis of sensitive data without sharing the data itself.
- Asking for answers that you can check, where the code, the assumptions and the sources are shown.
- Handing off an entire workflow, and testing whether the result can be trusted.

The course teaches these across 40 lessons, most of them hands-on exercises in Claude, and is meant for working life scientists at the bench, in computational work or in the clinic.